**Q: The Turkish Airlines app for Claude only does flight search, right?**

No, flight search is one of several things it covers. According to its listing in the Claude marketplace, the official Turkish Airlines MCP App lets you search and compare flights, check live flight status, and look up booking details and baggage allowance. The listing also names two features beyond flights and bookings: browsing city guides and discovering promotions. All of these, the listing says, happen "directly inside Claude." A traveler could therefore compare flights, read a guide to the destination city and check the baggage allowance on a booking through the same app.